The `docs/` directory of anthropics/commerce-agents, the repository of Claude Commerce Agents, contains three documents. `safety.md` covers the rules that are enforced. `backends.md` deals with mapping a deployment's own systems. `deployment.md` is about other platforms. Together they accompany the code of the repository's shopping agent and merchant agent, both of which are built on Claude.